# Worked Example: Following One Idle Event Back to Its Session

An agent built on Claude Managed Agents is drafting release notes and stops to wait for a tool permission approval. The developer's endpoint is subscribed to `session.status_idled`, so it receives this webhook, a notification of a major state change:

```json
{
  "type": "event",
  "id": "whe_9d5c1f7e...",
  "created_at": "2026-03-18T14:05:22Z",
  "data": {
    "type": "session.status_idled",
    "id": "sesn_01XYZ...",
    "organization_id": "8a3d2f1e-...",
    "workspace_id": "c7b0e4d9-..."
  }
}
```

The body names the event type and the session ID but does not include the session object. After verifying and parsing the delivery into `event`, the handler fetches the session with the Python SDK, where `notify_user` is the developer's own function:

```python
if event.data.type == "session.status_idled":
    session = client.beta.sessions.retrieve(event.data.id)
    notify_user(session)
return "", 204
```

This whole flow is in beta, and Managed Agents webhooks require the beta header `managed-agents-2026-04-01`.

The object being fetched is a stateful resource. A session's transcript remains stored until the developer deletes it, so returning `204` acknowledges the delivery and leaves the transcript in place.

Two data handling terms apply to what the handler just touched. Managed Agents, webhooks included, is not eligible for zero data retention (ZDR). The one exception is self-hosted Managed Agents under Legacy ZDR. Managed Agents is also not eligible for HIPAA. The small size of the webhook payload changes neither status.

These terms are tied to three endpoints: `/v1/sessions`, which covers sessions like `sesn_01XYZ...`, along with `/v1/agents` and `/v1/environments`.